**Code-based grading**

Code-based grading is a technique for prompt evaluations, the tests that measure how well a prompt for Claude performs. It adds an extra layer of validation by using program code to check two things about the output: whether it follows the correct format and whether its syntax is valid. The technique is especially useful when the prompt asks Claude to generate code, JSON, or regular expressions.